**Does order matter in my channel's inbound handler once I add permission relay to Claude Code?**

Yes. The inbound handler, meaning the loop or callback that receives messages from your chat platform, should work in three steps:

1. Gate on the sender first: `if (!allowed.has(message.from.id)) return`.
2. Test the text against the verdict format (`yes <id>` or `no <id>`). On a match, emit `notifications/claude/channel/permission` and return.
3. Only if it wasn't a verdict, forward the text as chat with `notifications/claude/channel`.

Checking the sender first keeps unauthorized people from approving or denying tool calls, and checking for a verdict before the chat path keeps approvals from reaching Claude as ordinary messages. Claude Code channels are in research preview.